A developer who wants to control when Claude loads a tool, who is permitted to call it, or how its inputs are validated does so on the tool's own definition in a Claude API request. Loading on demand is `defer_loading`, restricting callers is `allowed_callers`, and holding names and inputs to the definitions is `strict`. Placing a prompt-cache breakpoint uses `cache_control`, showing sample inputs uses `input_examples`, and fine-grained input streaming uses `eager_input_streaming`. These optional tool definition properties apply to entries in the `tools` array, user-defined tools included, though each property has its own list of tools that support it.